The Apollo.io connector for Claude searches for people in the database of Apollo, a B2B sales intelligence and sales engagement platform. Its Claude marketplace listing names four criteria for a people search: title, seniority, location, and time in role. A user can therefore look for prospects by the job they hold, how senior they are, where they are, and how long they have been in the position.